Steps three and four of Anthropic's method for measuring a Claude workload follow the baseline, which is a plot of score against spend for model tiers across effort levels. In step three, add the multimodel strategy that fits, advisor or orchestrator, only if the curve shows a gap that effort can't close, and then re-run the task suite. In step four, run the winner in shadow on a slice of traffic before cutover, and keep the suite running afterward.